**Removed a workspace, and its data started arriving**

Tomás, an on-call engineer at a logistics firm, took a load-testing workspace off a telemetry destination's list. Soon afterwards its spans began showing up at that destination, which was the opposite of what he wanted.

This is how the Claude API's Remove a Telemetry Destination Workspace endpoint (`DELETE /v1/organizations/telemetry_destinations/{destination_id}/workspaces/{workspace_id}`) works. The call only edits the list, and the result depends on what kind of list it is:

- Under `include`, the removed workspace's spans stop going to the destination.
- Under `exclude`, the removed workspace's spans start going to the destination.

Tomás's destination used `exclude`, so being on the list was what had kept the load-testing spans away. The same request against an `include` destination would have cut them off. He now reads the destination's `workspaces.type` before he removes anything.